**Seeing what changed since your last Claude Code update**

To find out what has changed since the last time Claude Code was updated, and to search through those changes, there is a slash command for the job. It used to be called `/release-notes`, and that spelling still worked after the rename. Version 2.1.345, released December 10, 2026, gave it the new name:

```
/changelog
```